Ten headings organize what Anthropic's privacy-legal plugin records about a privacy team. Three cover the setting: Who we are, Who's using this, and Available integrations. Four cover working practice: DPA playbook (data processing agreements), Privacy policy commitments, PIA house style (privacy impact assessments), and DSAR process (data subject access requests). The last three are Escalation, Seed documents, and Outputs. Together they form the "Privacy & Data Protection Practice Profile" template in the cold-start-interview skill of the claude-for-legal repository.